The innermost `$next` of the middleware chain is where the Anthropic PHP SDK handles authentication. Inside that closure, it refreshes access tokens and signs or authorizes requests to cloud platforms. Any change that your middleware makes to a request therefore comes before signing, and the request is signed again each time you call `$next`.